Every time a sailing-school scheduler changes its weather function, the developer also edits a hand-written description of the function's inputs for Claude, and the two keep drifting apart.

The Anthropic Python SDK's `@beta_tool` decorator removes the second copy. It lets a pure Python function act as a tool (tool use is also known as function calling) and generates the tool schema from the function's signature and docstring. Anthropic's documented example uses type hints, a docstring with `Args:` and `Returns:` sections, and a JSON string as the return value:

```python
import json
from anthropic import Anthropic, beta_tool


@beta_tool
def get_weather(location: str) -> str:
    """Get the weather for a given location.

    Args:
        location: The city and state, for example, San Francisco, CA
    Returns:
        A JSON-encoded string with the location, temperature, and weather condition.
    """
    return json.dumps(
        {"location": location, "temperature": "68°F", "condition": "Sunny"}
    )
```

The decorated function is passed to `client.beta.messages.tool_runner(...)`.